**Q: So even after our estimator approves it, a line that rfq-to-quote built from text alone stays a rough number. Have I got that right?**

Yes. In Claude for Manufacturing, a Path A line (written specifications, no drawing) is a ROM, or rough order of magnitude, and never a firm quote. A yes at Gate 3, the estimator's review, does not make it firm, and neither does an override.

The `quote-build` skill labels the line ROM on the internal sheet and calls it a budgetary estimate on the customer document. A firm quote needs a drawing, and the drawing re-runs step 7, the design step, as C2. Without Fusion, a hand-entered feature list (`origin: hand_entered`) is used, and it is still a ROM.